While planning a lease-summary tool, a product manager named Graham asks which model came out ahead in Anthropic's published example, and how a handful of misses could produce a pass rate of only about two thirds. The Claude Cookbook guide "Summarization with Claude" (August 7, 2024) recorded a run in Promptfoo, an open source LLM evaluation toolkit, that compared two older models, Claude 3.5 Sonnet and Claude 3 Haiku. Claude 3.5 Sonnet was the best performer, with a 66% pass rate across all evals and only 3 failed tests out of 45. The scoring was strict: when a single test failed for a prompt, the prompt was deemed a fail. Graham should treat the figure as a record of those older models on notional data, either generated by Claude or taken from the SEC government website.